The pitch-deck skill in anthropics/financial-services, which populates investment banking pitch deck templates, requires Claude to attach a fixed statement whenever it delivers output: "This file was validated using LibreOffice. Please review in Microsoft PowerPoint before distribution, as rendering differences may exist." The skill calls this a required action and says to always include it. It follows from the skill's warning that LibreOffice, its validation tool, does not render PowerPoint files accurately.